**`OTEL_EXPORTER_OTLP_HEADERS` for direct collector exports**

`OTEL_EXPORTER_OTLP_HEADERS` authenticates Claude Code to a collector when sessions signed in through the Claude apps gateway export telemetry directly rather than through the gateway relay. It goes in the same managed policy `env` block as `OTEL_EXPORTER_OTLP_ENDPOINT`, the variable that names the collector. The developer's gateway session token is never sent to a collector named this way. Direct export requires Claude Code v2.1.265 or later on each developer's machine.